**Q: I run Claude Code on a remote box over SSH from Kitty, no tmux. I remember having to hardcode the terminal name in settings to get desktop notifications. Is that still needed?**

Only on older versions. From Claude Code v2.1.326 on, leave `preferredNotifChannel` at its default, `"auto"`, to receive desktop notifications in Ghostty, Kitty, or iTerm2 over SSH outside tmux. What you remember applies before v2.1.326: there you set the value to `"iterm2"`, `"kitty"`, or `"ghostty"` to match your terminal. Make that change on the machine running Claude Code, which in your case is the remote host. For Kitty on an older version, the entry in `~/.claude/settings.json` is:

```json
{
  "preferredNotifChannel": "kitty"
}
```

iTerm2 also needs alert forwarding enabled in its own settings.